Paying three times as much ought to catch more bugs, reasons the founder of a beekeeping-records app, who is about to run a codebase-wide search on Claude Fable 5.1 instead of Claude Opus 5.5. Anthropic's measurements of that pair at `high` effort do not support the assumption.

On the internal defect-search benchmark, with each model working alone on Claude Managed Agents, Claude Fable 5.1 at `high` averaged an F1 score of 0.847 for $716 USD per run. Claude Opus 5.5 at `high` averaged 0.850 for $236 USD. Fable 5.1 came out 0.3 points lower, and the 95% interval ran from 1.5 lower to 1.0 higher. Because that interval includes zero, neither model measurably led.

Between these two configurations, Claude Opus 5.5 at `high` gives the founder a similar score on this kind of task at about a third of the price.